A stranger should be able to read a proposal's scope and judge whether the job got done. A line such as "Upgrade the HVAC system" fails that test. One that states how many rooftop units are replaced and with which model, what gets reconnected and that the old units are hauled away passes it. Hence the call for quantities, equipment and locations, plus sequence where it matters. This is the standard that the proposal-builder skill in Anthropic's Small Business plugin sets for the part of a proposal titled "What we'll do".